**Runbook: the database disk is filling on a Docker Compose deployment**

Use this procedure for self-hosted Claude Managed Agents on Docker Compose. Every session has a volume for its files. These volumes have no size limit and sit on the same disk as the database, so enough of them can fill the disk and stop the database.

1. **Measure.** List the size of each volume:

   ```bash
   docker system df -v
   ```

2. **Do not prune.** Never run `docker volume prune --all` on the Docker host. Live sessions that are between turns would lose their files.

3. **End finished sessions in the right order.** Archive before you delete. A deletion discards any changes to memory stores that the session's sandbox has not yet saved, and archiving first gives the sandbox time to save them.

4. **Expect a delay.** The stack removes an archived session's volume within about 1 hour and a deleted session's within about 2 hours. A session ended by a failure holds its volume until 7 days after its last turn, archived or not. One that is waiting for your client or a worker to answer a tool call holds it for the entire wait.

5. **Review idle retention.** An idle session with no tool call waiting keeps its volume for 7 days after its last turn. `CMA_SANDBOX_WORKSPACE_KEEP` in `.env` sets this period in days or hours, for example `12h`. The other idle variable, `CMA_SANDBOX_MAX_IDLE`, controls something different: how long a sandbox keeps running after a turn, 1 minute by default.

6. **Keep monitoring** the disk, and free space whenever it runs low.